**Q: Any way to see the current model and how full the context is, at a glance, in Claude Code?**

Use the `statusLine` setting, which shows a status line below the prompt. This example for `~/.claude/settings.json` displays the model name and the percentage of context used:

```json
{
  "statusLine": {
    "type": "command",
    "command": "jq -r '\"[\\(.model.display_name)] \\(.context_window.used_percentage // 0)% context\"'",
    "padding": 2
  }
}
```

The `type` is `command`, and the command here is a `jq` expression. It puts `.model.display_name` in square brackets and follows it with `.context_window.used_percentage` and the text `% context`. Copy the escaped quotes and double backslashes exactly, because the command sits inside a JSON string.